Before a meeting with the legal department, an HR business partner wants to know what information the lawyer will need for a letter about a departing manager's exit.

If the lawyer uses the demand-intake skill from the litigation-legal plugin in Anthropic's claude-for-legal repository, eight core questions are always asked. They cover demand type, parties, triggering event, legal/contractual basis, desired outcome, deadlines, prior outreach and distribution.

The first question sorts the letter into one of six values:

```
payment | breach-cure | cease-desist | employment-separation | preservation | other
```

The departing manager's letter fits `employment-separation`. The eight questions form the fixed part of the intake. They come after the posture step on tone, response window, marking and signer, and a strategic block follows them if the demand is material or the user passed `--full`.